**Same credentials, different hands**

Every MCP tunnel deployment on Claude Platform ends up with a tunnel token, a CA with a server certificate, and that CA registered with Anthropic. What differs is who produces them. An operator working manually gets the token from the Claude Console, generates the CA and certificate personally, and registers the CA in the Console; this always begins with a Console-created tunnel and requires `openssl` version 1.1.1 or newer. With programmatic access, all three steps fall to the setup component. MCP tunnels are currently a research preview.